The order of steps around an overridden `execute` is fixed for a beta browser toolset driver in Anthropic's Python and TypeScript SDKs:

1. The URL policy, the file policy, and `confirm` run.
2. Your code placed ahead of the parent's `execute` call runs.
3. The parent's `execute` runs.
4. Your code placed after that call runs and receives the result.

Step 2 is allowed to change the call's input. The SDK doesn't repeat its checks on that changed input.